Each job for an e-learning publisher's link-checking agent concerns a different course repository, and the agent's commands run in containers that the publisher operates. Something has to put the right repository in front of the agent every time.

With a Claude Managed Agents (beta) `self_hosted` environment, that work belongs to the publisher. Anthropic mounts `file` and `github_repository` resources into the container only in `cloud` environments, and a self-hosted environment rejects them with a 400. The supported pattern has two steps. First, the code that starts the session passes a pointer, such as the repository address or a file location, through `sessions.create(metadata={...})`. Second, the publisher's orchestrator, its own code that prepares sandboxes, uses that pointer to clone the repository or fetch the file before dispatching the work, so the material is on disk when tools run.